**Where do I find a Claude Code session's own address for incoming messages? And what if there isn't one?**

Run `/status` in the session. When the session has cross-session messaging, the feature that lets Claude send text between your Claude Code sessions, the output includes a row labeled `Peer address`. Normally the row holds that session's own inbox address: the path of the socket where other sessions on the machine deliver messages, prefixed with `uds:`. If Claude Code couldn't set up an inbox, the row reads `unavailable` and gives the reason. That happens on macOS and Linux when Claude Code can't accept any directory for the socket, and the `--debug` log then records the full refusal.